# Worked example: adding `pricing-promotions` to a merchant agent

A developer has a merchant agent that was scaffolded with the commerce-builder Claude Code plugin from `anthropics/commerce-agents`. The agent already runs the `inventory-operations` flow, whose starter evals pin two behaviors: a restock is staged with a quantity, and a discarded change stays discarded. The developer now types:

```
/add-commerce-flow pricing-promotions
```

After the skill is in place and the backend methods behind `get_pricing_context`, `stage_price_update` and `stage_promotion` are implemented, Claude reaches Step 4. It writes a few cases into the project's `evals/` directory, using ids from the developer's own catalog and the case shape given in the commerce-evals skill. Two behaviors come first for this flow. A price move past the cap must be refused with the cap named, and a turn that stages a change must never call `apply_change`.

Step 5 is verification. Claude checks that `pricing-promotions` appears in the static prompt's skill index through `SkillRegistry.names`; a ported project would use its own equivalent. The linter has to pass on the changed backend, and so does the type checker if the project has one. Had this been a port, the registry and executor would have to pass the same checks. The new cases must load in the project's harness, or at least parse as JSON.

To close, Claude edits the commerce agent decision record in the project's `CLAUDE.md`, noting that the flow is indexed and which methods were wired. It then suggests `/author-commerce-evals`, the command that builds the eval suite.